**`IZoomVideoSDKRawDataPipeDelegate`**

`IZoomVideoSDKRawDataPipeDelegate` is the interface an app implements to receive frames from the Zoom Video SDK's Raw Data Pipe on Windows. The example in the partner-built Zoom plugin in Anthropic's knowledge-work-plugins repository overrides two methods. `onRawDataFrameReceived(YUVRawDataI420* data)` delivers each frame. `onRawDataStatusChanged(RawDataStatus status)` reports status, and the value `RawData_On` means video has started.

```cpp
class VideoRenderer : public IZoomVideoSDKRawDataPipeDelegate {
public:
    void onRawDataFrameReceived(YUVRawDataI420* data) override {
        if (!data) return;
        // handle the frame
    }

    void onRawDataStatusChanged(RawDataStatus status) override {
        if (status == RawData_On) {
            std::cout << "Video started" << std::endl;
        } else {
            std::cout << "Video stopped" << std::endl;
        }
    }
};
```